**Our app's spans go to one tracing backend and the Claude API destination points at another. Can I still get a single trace per Anthropic SDK call?**

Not with that split. Once SDK tracing is set up and you call the Anthropic SDK inside your own OpenTelemetry span, there are three levels: your span holds the SDK span, and the SDK span holds the Claude API span. An observability platform can show them as one trace only when it receives all of them, so send every level to the same platform. Check your propagator as well. The SDK writes the `traceparent` header with whichever propagator your application uses, so an application on a non-W3C format such as B3 must also add the W3C trace context propagator.